An open-source maintainer has a freshly implemented change in front of her and suspects that it repeats an existing helper and strays from the project's usual style. She wants it read critically before the final checks run. Harness Loop by Thinh Le, a plugin in the Claude plugin marketplace, places this at stage 4 of the Harness loop with the harness-review skill. The listing says to use it after implementation and before verification. It reads the change set for four things: correctness, contract fidelity, duplication and convention drift. It then reports findings and triages them. Her repeated helper falls under duplication, and the style mismatch falls under convention drift. She uses harness-review once the stage 3 skill, harness-write, has done its work, and moves to harness-verify at stage 5 afterwards.